**The `server-side-fallback` beta and Claude API batches**

A `server-side-fallback` beta does not make `fallbacks` usable in a Claude API batch, because batches don't take that setting. The beta only determines how a request that sets `fallbacks` fails.

| Batch contains a request with `fallbacks` | Outcome |
| --- | --- |
| With a `server-side-fallback` beta | Creating the batch fails with a 400 error that names the request |
| Without such a beta | That request comes back as an errored result |